Curious about why Claude ranked one grant proposal draft above another, a developer of a nonprofit writing tool goes looking for the word-for-word reasoning in the API response.

The Claude Messages API doesn't return that. Thinking, Claude's working-out before it answers, arrives in `thinking` blocks placed ahead of the answer, and each block holds either a summary or no text. The raw thinking is never included in readable form. Every block also holds a `signature`, an encrypted copy of the full thinking, which Claude can pick up in a later turn.

For something readable, the developer asks for the summary, here in Python with Claude Opus 5.6:

```python
import anthropic

client = anthropic.Anthropic()

response = client.messages.create(
    model="claude-opus-5-6",
    max_tokens=16000,
    thinking={"type": "adaptive", "display": "summarized"},
    messages=[{"role": "user", "content": "Which draft is stronger, and why? ..."}],
)
```

For follow-up questions, the whole response goes back into `messages` with the thinking blocks unchanged.